**Brief for volunteers: choosing an account and device for a live connector sign-up check**

Thanks for helping check our Claude connector. Anthropic has turned on sign-up from our connector, part of signing in with Claude (a beta service), so people who add it from our listing may see a dialog box offering **Continue with Claude**. Some setups never show that dialog box, so pick yours with care.

*Account.* Use a Claude account on a Free, Pro, Max, or Ultra plan. It must not have our connector yet, and it must have no account in our product. Avoid these:

- An account in a Claude Enterprise organization, which gets no dialog box from the listing. The connector's test page on claude.ai is an exception and can display it for Enterprise accounts.
- Adding the connector for a whole Team organization. The person doing that sees nothing, although members see the dialog box when they first connect.
- An organization where an admin manages how members sign in to our connector.

*Device and browser.* Claude for iOS and Claude for Android show no dialog box. Use a browser that isn't logged in to our product.

*Route.* Add the connector from the listing itself. Entering our server as a custom connector produces no dialog box. Neither does adding a plugin (a bundle of connectors and tools) that contains ours alongside others, though the dialog box can still turn up later, during the plugin's setup.

*What to do.* Click **Continue with Claude** in Claude's dialog box and finish the connection. The pages you pass through should be the ones that the test page shows. Report any difference.